**Q: Just added Zapier to Claude and I'm staring at a blank chat. What sort of thing do people ask it?**

The Zapier connector's listing in the Claude marketplace offers four starter requests under "Try asking":

- "When a new lead comes in, add it to my CRM and text me."
- "Sync two apps so new Shopify orders land in Google Sheets."
- "Which QuickBooks invoices are unpaid?"
- "Post this update to our LinkedIn company page."

The first two describe ongoing automations that react to a new lead or a new order. The last two are one-off jobs: a lookup in QuickBooks and a single LinkedIn post. Each is written in everyday language, with no tool names required.